**What exactly do I hand back from `screenshot` in Python? Raw bytes, a file path, something else?**

Return a `BetaScreenshotResult` whose `data` is the base64-encoded PNG and whose `media_type` is `"image/png"`. This applies to drivers for the computer toolset, which is in beta in the Claude Python SDK. The coordinates that Claude sends in its calls are pixel positions in the image you returned. The `cursor_position` tool has its own result type, `BetaComputerCursorPositionResult`, with `x` and `y`. Below, `self.display` is your own desktop wrapper:

```python
def screenshot(
    self, context: BetaToolsetCallContext, input: BetaComputerScreenshotInput
) -> BetaScreenshotResult:
    data = self.display.png_base64()
    return BetaScreenshotResult(data=data, media_type="image/png")

def cursor_position(
    self, context: BetaToolsetCallContext, input: BetaComputerCursorPositionInput
) -> BetaComputerCursorPositionResult:
    x, y = self.display.cursor()
    return BetaComputerCursorPositionResult(x=x, y=y)
```